**One of our build machines has a .NET SDK older than version 6. A teammate says any SDK version should be fine for the csharp-lsp plugin in Claude Code. Is he right?**

He is mistaken. The csharp-lsp plugin, Anthropic's C# language server plugin for Claude Code, requires .NET SDK 6.0 or later. That is the only item under Requirements in its README, and an SDK older than 6.0 falls short of it. For a newer SDK, the README links to Microsoft's .NET SDK download page at https://dotnet.microsoft.com/download. Once a qualifying version is on the machine, the recommended way to add the csharp-ls language server is `dotnet tool install --global csharp-ls`.